**Is there a way to flush old OAuth metadata for a tunneled connector?**

No. When an edit to OAuth metadata hasn't reached a connector that runs over an MCP tunnel in Claude Enterprise, Claude is still working from a copy it saved earlier, and that copy can't be cleared. The edit takes hold once a sign-in causes Claude to read the metadata again. One group of settings is exempt: the issuer and endpoints entered in a Tunnel OAuth configuration aren't influenced by the saved copy.